**Q: We've had a couple of scary paydays lately. What kinds of warnings does the cash-flow-snapshot skill raise?**

Step 5 of the cash-flow-snapshot skill in Anthropic's Small Business plugin flags two kinds of risk in its worked example. The first is a payroll crunch, raised when payroll falls before receivables arrive on their lag-adjusted dates (due date plus the customer's usual delay). It is assessed on low-band inflows, the low end of the forecast, and it comes with a recommendation to confirm receivables timing with the customers before payroll. The second is late-payer risk, raised when a customer's habitual lag pushes its invoice past the payroll date. In the sample data, Acme Corp historically pays 18 days late, so its invoice due Apr 10 shifts to April 28, after the April 15 payroll.